AgentMail is a plugin listed in the Claude marketplace. Its listing describes it as a way to give an agent its own email address, kept separate from the user's mailbox. With AgentMail, the agent can create inboxes, send and receive email, and automate email workflows. The plugin also lets the agent create accounts with AgentID, which uses an AgentMail inbox as the agent's identity at third-party services.